**Q: We have an older Claude Agent SDK deployment on Microsoft Foundry. I've flipped `snapshot` both ways and nothing changes. Am I setting it wrong?**

Check the Claude Code version first. The `snapshot` option controls whether Claude Code reuses the system prompt recorded on a session's first request or rebuilds it each time. Before Claude Code v2.1.268, sessions that don't fetch feature flags rebuilt the prompt on every request, and `snapshot` had no effect. That group included sessions on Microsoft Foundry, Amazon Bedrock, and Google Cloud's Agent Platform.

If your deployment runs a release older than v2.1.268, that explains what you see. The field itself also requires `@anthropic-ai/claude-agent-sdk` v0.3.257 or later for TypeScript, or `claude-agent-sdk` v0.2.153 or later for Python.